A junior developer at an insurance broker notices that her nightly connector export lists names only from early in the alphabet. Her script makes a single request, saves the rows and exits.

The beta Get Connector Usage endpoint (`GET /v1/organizations/analytics/connectors`) sorts results by connector name and uses cursor-based pagination, so one response may be only the first page. The response has two top-level fields:

```json
{
  "data": [],
  "next_page": "next_page"
}
```

`data` is the array of connector activity rows, shown empty here. `next_page` is an opaque cursor for the next page, and it is null when there are no more results. Her script should collect `data`, check `next_page`, and continue requesting pages until that value is null. Because the cursor is opaque, she uses it exactly as returned. The endpoint requires a Claude Enterprise plan and a `read:analytics` API key.